As AI lowers the cost and raises the speed of operating online for bad actors, threats appear in forms such as cloned websites, fraudulent apps and fake executive profiles. One response is to use AI agents to find the networks behind these threats and take them apart. That is the purpose of the fleet of cyber agents that Outtake built.